A database administrator is asked to let an automated assistant tidy up the company's data warehouse, and she balks at the idea of it deleting tables with nobody watching. Dexter Horthy of HumanLayer ran into the same reluctance. While building autonomous AI agents to manage SQL warehouses, he noticed that companies weren't comfortable giving AI applications unsupervised access to sensitive operations like dropping database tables. As Anthropic recounted in its November 2025 article on Y Combinator startups using Claude Code, that realization became HumanLayer's core insight: often the most useful functions in any software are also the most risky. This holds especially for systems powered by large language models (LLMs), because they are non-deterministic. The article described this discomfort as a fundamental but understandable challenge to adopting agents.